**How to total a month of Zoom Video SDK usage with the Session Quality API**

The Zoom plugin's minutes-calculation guide, in the anthropics/knowledge-work-plugins repository, recommends this approach (its Method 1) over webhook tracking (Method 2), calling it the most accurate because it uses Zoom's built-in analytics. The result is in participant-minutes, the combined time all participants spent in sessions. Every request carries an `Authorization: Bearer` header with an access token.

1. **Build the date range.** Start on day 01 and compute the final day of the month:

```javascript
const from = `${year}-${String(month).padStart(2, '0')}-01`;
const lastDay = new Date(year, month, 0).getDate();
const to = `${year}-${String(month).padStart(2, '0')}-${lastDay}`;
```

2. **List the sessions.** Call `GET https://api.zoom.us/v2/videosdk/sessions` with the params `from`, `to` and `page_size: 300`.

3. **Fetch each session's participants.** Call `GET https://api.zoom.us/v2/videosdk/sessions/{sessionId}/participants`, also with `page_size: 300`.

4. **Compute each person's minutes.** Wrap `join_time` and `leave_time` in Date objects, subtract, divide by 1000 and then by 60, and round to two decimals. Adding these values gives the session's total.

5. **Add up the sessions.** The sum across all listed sessions is the monthly figure.

For a summary of one session, use `GET https://api.zoom.us/v2/videosdk/sessions/{sessionId}`. The guide's sample reads `session_name`, `start_time`, `end_time`, `participant_count` and `duration` from that response, where `duration` is the total session minutes.